**The advisor tool within a multi-tool turn**

Claude's advisor tool (`advisor_20260301`, beta in the Messages API) lets the executor, the model generating the response, ask a higher-intelligence advisor model for a plan or course correction. When other tools share the request's `tools` array, the executor can search the web, call the advisor and use your custom tools, all in the same turn. The plan that comes back can inform which tool the executor reaches for next.